Three people at a regional veterinary chain disagree about how to update the software that lets Claude call their appointment system. One remembers a procedure from last year, one found a teammate's old notes, and the third wants to redeploy and see what happens.

That software is an MCP tunnel in Claude Enterprise, and the correct migration steps depend on what the tunnel runs today. Following the wrong ones can cut the tunnel off, so redeploying on a guess is risky.

First decide whether migration is needed at all: it is when the tunnel doesn't run a supported release, or when it needs a later one. Then open the tunnel's page in **Organization settings > Tunnels** (claude.ai/admin-settings/tunnels). The sections, banners and tokens shown there identify the starting point, and the starting point determines whether to upgrade, request access or replace the tunnel.